**The agent was supposed to read last week's notes from its memory store and says the folder is blank. Is the data gone? Our self-hosted Claude Managed Agents worker is the `ant` CLI.**

The CLI worker is the cause of the blank folder. Anthropic stores the contents of a memory store, and they get copied into your sandbox for the session, but the `ant` CLI worker does not mount memory stores. The session still runs, which makes the gap easy to miss. The agent finds nothing at `/mnt/memory/<store-name>/`, and anything it writes there does not sync back to the store.

Serve such sessions with the SDK's `EnvironmentWorker`. You can also keep `ant beta:worker poll --on-work` on the host and run `EnvironmentWorker.handle_item()` inside the per-session sandbox.